**Deciding whether Certificate Maker fits a request**

Certificate Maker, a plugin in the Claude marketplace, makes printable certificates from names. The checks below compare a request with what its listing describes.

**Check the kind of document.** One of the plugin's components, certificate-maker, is described as being for use when someone wants a certificate, an award or a diploma to print. A request for any of those three matches the stated purpose.

**Check the quantity.** A long list is not required. The description of certificate-maker covers a single document as well as one for each name on a list, so both a lone award and a full set fall within it.

**Check the group and the occasion.** The plugin is presented as being for a sports club, a class, a course or a team at work. The certificate-maker description adds examples of its own, among them an award for a sports team, a school class or a medal ceremony.

**Check the expected result.** Each person on the list gets one finished page. All of the pages share the same design, and they carry the reason, the date and lines to sign on.

As an illustration, a teacher with a list of pupils who wants a matching award for each one, dated and ready for signatures, meets all four checks. So does a coach who needs one printed award for a medal ceremony.